How much code does it take to summarize older turns in a Claude API application? Writing the summarization call, its prompt and the history rewrite describes a summarizer built by the developer. Writing a loop that asks the API for a summary and swaps it in describes compaction on demand. Adding just one parameter to the requests already being sent describes compaction at a token threshold. The last two are beta features in which Claude writes the summary on the server.